An application that starts many Managed Agents sessions with the same model, system prompt and tools should not rebuild that definition on each run. The definition is created once and remains available, so later work only has to point at it by ID. In the Anthropic C# SDK, that means a single call to `client.Beta.Agents.Create`, followed by reuse of the returned `agent.ID`. The persistent object behind this pattern is the agent.